A translation marketplace lets an agent clean up its website code, and an engineer proposes storing the agent's house rules in the same GitHub project that contractors push to. She assumes someone at the platform checks those files before the agent follows them.

Nothing checks them. In Claude Managed Agents, a repository mounted with the `github_repository` resource (cloud sandboxes only) has its root `.claude/skills` directory scanned when the session starts, and the skills found there become agent instructions with no review step. Skills are filesystem-based bundles of workflows and guidance.

That puts everyone with commit power inside the trust boundary. A contributor, a merged pull request from outside the company, or a compromised dependency could add a skill or rewrite an existing one. The marketplace should mount only repositories it trusts and count its contractors among the people who can instruct the agent.